**Raised effort and a few replies still skip reasoning**

*I turned effort up expecting Claude to reason on everything. Most replies now include a thinking block, but quick ones like "convert this date" don't. Did the setting fail to apply?*

Those gaps don't indicate a failure. With adaptive thinking on the Claude API, Claude skips thinking on requests it can answer directly, and no effort level guarantees a thinking block. A date conversion can come back with only the answer.

Raising effort is the right move when requests that returned without thinking needed more reasoning than they got. It isn't a switch that forces a block into every response, so write your code to accept responses with and without one: select blocks by `type` and read the answer from the `text` blocks.